**Q: Can I just check for `-32601` after `server/discover` and run `initialize` when I see it?**

No. MCP specification 2026-07-28 says a stdio client's fallback to the legacy `initialize` handshake MUST NOT be keyed to one specific error code. Legacy servers handle unknown requests that arrive before `initialize` in implementation-defined ways. Some return `-32601`, some return `-32602`, others use a different error, and some never reply. A check on a single code would miss the rest. Write the logic by exclusion: a `DiscoverResult` or a recognized modern error such as `UnsupportedProtocolVersionError` means the server is modern, and any other error or a timeout means you fall back to `initialize`.